A fitness-studio management platform wants to sort access records by gym, but some records arrive without a customer ID and pile up in an "unknown" group. The platform offers Enterprise Frontier Safeguards (EFS), and these are Access Transparency records from its Compliance API Activity Feed.

Tracing takes two steps. The record's `user_profile_id` identifies the customer when it is present. Otherwise, `resource_details.id` is the message ID, which the platform matches against its own log of message IDs. In Python, with the record as a dictionary and the log mapping message IDs to customers:

```python
def customer_for(record, message_log):
    if record.get("user_profile_id"):
        return record["user_profile_id"]
    message_id = (record.get("resource_details") or {}).get("id")
    return message_log.get(message_id)
```

A record that has neither field doesn't name a customer, so it can't be assigned to any gym.